**What can Claude actually do once the Craft.io MCP server is connected?**

Craft.io's listing in the Claude marketplace names three things. Claude can query and manage backlog items, it can draft PRDs (product requirements documents) grounded in real customer evidence, and it can prioritize work across workspaces and portfolios. According to the listing, all of this happens without you leaving your AI workflow, and Claude works "with full awareness of your product context." The MCP server is the piece that links Claude to Craft.io, a product management platform that holds work items, customer feedback and strategic objectives and key results.